**Q: My laptop has an active Anthropic profile, but Terraform seems to be ignoring it. Why would that happen?**

The active profile is the last place the Anthropic Terraform provider looks, so any credential higher on the list wins. The provider stops at the first credential it finds, checking in this order:

1. `profile`, `api_key`, or `auth_token` written in the provider block
2. `ANTHROPIC_API_KEY`
3. `ANTHROPIC_AUTH_TOKEN`
4. The profile that `ANTHROPIC_PROFILE` names
5. The federation environment variables
6. The active profile

A leftover `ANTHROPIC_API_KEY` in your shell is enough to outrank the active profile, and it also outranks `ANTHROPIC_PROFILE`. Unset the variables you don't want, or name the profile with `profile` in the provider block, which comes first.